**Reaching local-network hosts from background sessions on macOS 15 and later**

A command that contacts a host on your local network may succeed in the terminal and still fail inside a background session in Claude Code's agent view (research preview). On macOS 15 and later, this happens when the background session doesn't have Local Network permission. Should macOS show a prompt about finding devices on local networks, choose **Allow** and then ask the same session to rerun the command. The failure shows up as the error `connect: no route to host`.